**Q: Is there a separate switch for "Always allow" on MCP tools that write or change things? I manage Claude Desktop on 3P.**

Yes: `mcpWriteToolsAlwaysAllowEnabled`, labeled "Allow persistent approvals for write tools". It is a boolean managed-configuration key for Claude Desktop on 3P (third-party deployments), available since version 19.9903.0. It lets people choose "Always allow" for MCP tools that are not marked read-only, so the dividing line is the read-only marking on the tool.

It depends on the broader key `mcpPersistentAlwaysAllowEnabled`, which offers the persistent approval options for MCP tools in general. While that broader key is off, `mcpWriteToolsAlwaysAllowEnabled` does nothing, and enabling it will not bring "Always allow" back for write tools.